**My manager wants to announce the final score from our Claude app's tuning loop. The eval was too small to split, so we scored everything each round. Publishable?**

No. Skipping the split is the right approach for a small eval, or for a cross-case metric such as ranking that fragments inside a slice. In that mode you score the whole set every round, use reps (repeated runs of each prompt) to tighten the noise, and have the analyzer, which proposes changes, read a few targeted failure transcripts rather than a fixed slice.

The cost is that no held-out set exists. Label per-round scores as directional: good for iterating, not for publishing. An improvement that holds across reps is still real signal.